Adding a token to the shared environment file seemed convenient to a developer on a museum audio-guide scripting tool, who wanted to check one museum's link from the terminal. That same file also feeds the production service, which uses the Anthropic SDK with Workload Identity Federation.

For Claude Platform OAuth linked billing (beta), the status check in cURL looks like this:

```bash
curl "https://api.anthropic.com/v1/user_profiles/uprof_01HV9Z?oauth_app_id=clid_01ABcDeFgHiJkLmNoPqRsTuV" \
  -H "authorization: Bearer $ANTHROPIC_AUTH_TOKEN" \
  -H "anthropic-version: 2026-10-21" \
  -H "anthropic-beta: user-profiles-search-2026-08-30"
```

`ANTHROPIC_AUTH_TOKEN` contains the access token of the app's operator service account, obtained from the workload. The variable belongs only in the shell that runs cURL. If the SDK or the CLI finds it, they would use it instead of federation, so the developer should keep it out of the shared file.